Finding, reading, writing, editing and organizing notes in Wander, storing images and files in a vault, viewing history and reversing changes are all handled by one component of the Wander.md plugin for Claude, as its marketplace listing describes it. Publishing a note and deleting a note are also covered, and the listing says those happen when asked. The component that does this work is named wander-notes.